Five things define how a particular legal team judges a vendor contract: its own standard positions (as opposed to market standard), the fallbacks it has previously accepted, what it never accepts, who approves what, and a single deal-breaker checked first. In Anthropic's claude-for-legal repository, the commercial-legal plugin keeps these in a playbook inside `~/.claude/plugins/config/claude-for-legal/commercial-legal/CLAUDE.md`. Reading that file ahead of the agreement itself, and treating it as authoritative, is the precondition written into the vendor-agreement-review skill.